**Q: Once my report pack is scheduled, it just shows up with no questions, right?**

Right. Under the report-pack skill in Anthropic's Small Business plugin, every scheduled run repeats Steps 1 through 3: `report-builder` produces the report pack, `business-pulse` adds the context snapshot, and both go out as a single delivery. The skill tells Claude to ask no questions on these runs, request no re-confirmation, and make no cadence offer. Its reasoning is stated in one sentence: "A scheduled report that asks the owner anything has stopped being scheduled."